The `/demand-draft` skill in the litigation-legal plugin of Anthropic's claude-for-legal repository matches a demand letter's consequence language to its tone posture:

- `relationship-preserving`: "We hope to resolve this without further action."
- `measured`: "If not cured within [N] days, we will consider our options, including litigation."
- `scorched-earth`: "Failure to cure within [N] days will result in immediate legal action, including [specific relief]."

Where the tone could shift, the draft includes a compact alternative phrasing in brackets, such as a more assertive version of the same sentence.